The "Connectors" menu in Claude's chat interface enables or disables each Google connector individually. Click the plus sign, hover over "Connectors," and toggle a connector on or off. Gmail, Google Calendar, and Google Drive each have a connector, and live editing of Google files uses separate Google Docs, Google Sheets, and Google Slides connectors alongside them.